It can take more than one fresh session before a Team or Enterprise user sees computer use, the public beta for app and screen control on macOS, in the Claude Code CLI. The sequence begins with an Owner confirming the user's access. Next comes a new session, and if the entry hasn't shown up, one more session after that. The entry to look for each time is `computer-use` in the `/mcp` list.